**Inherited an MCP tunnel on Helm with `setup.enabled: false` and an old `mcp-tunnel/` folder. How do I renew its server cert?**

That folder is what you need. Without programmatic access, Anthropic's MCP tunnel chart (research preview on Claude Platform) deploys no renewal CronJob. From inside `mcp-tunnel/`, sign a fresh server certificate with the existing CA, which you must not regenerate, then re-apply the Secret:

```bash
export TUNNEL_DOMAIN=YOUR_TUNNEL_DOMAIN_HERE
openssl req -new -key data/tls.key -out /tmp/server.csr \
  -subj "/CN=${TUNNEL_DOMAIN}"
openssl x509 -req -in /tmp/server.csr \
  -CA data/ca.crt -CAkey data/ca.key -CAcreateserial \
  -out data/tls.crt -days 90 -extfile data/tls.ext

kubectl -n mcp-tunnel create secret generic mcp-tunnel-cert \
  --from-file=tls.crt=data/tls.crt --from-file=tls.key=data/tls.key \
  --dry-run=client -o yaml | kubectl apply -f -
```

The proxy hot-reloads the certificate from the Secret mount.